**Briefing for supervising professors: what to expect when setup ends**

*Subject:* the cold-start-interview skill in the legal-clinic plugin of Anthropic's claude-for-legal repository.

**Scope.** The interview is a one-time setup for the professor who supervises a law school clinic. It writes a practice profile, the file of clinic context that the plugin's other skills read. You decide the supervision style, and the interview's part is limited to asking about it and recording your answer. Student onboarding is outside its scope and is handled by a separate skill, `/ramp`.

**The offer of a first task.** With the profile written, the skill has Claude offer a list of the concrete things the plugin does best, which is meant to be specific and not a generic template. The skill calls the two difficulties behind this the cold-start problem, in which the supervisor does not know what to do first, and the value-prop problem, in which the supervisor does not know what the plugin can do. If you named a concrete first task during the interview, Claude is told to leave the offer out.

**The closing note.** Claude is instructed to finish by explaining that the profile gets better as you use the plugins. When a skill's output feels off, the cause is usually a position to tune, and the note says the output will identify which one. You can make the change by saying either of these, and the relevant skill will write it:

- "update my playbook to prefer X"
- "change my escalation threshold to Y"

By the skill's own account, ten minutes of setup yields a working profile, and a month of use yields one that reads as though you wrote it yourself.